**`structuredContent` and Claude Code's `--permission-prompt-tool`**

`structuredContent` must be absent from the answer of a tool passed to `--permission-prompt-tool`, and your MCP SDK may add it on its own. Register the tool so that it is left out:

* `FastMCP` or `MCPServer` from `mcp.server`: use `structured_output=False`
* `FastMCP` from `fastmcp`: use `output_schema=None`, and return a string
* MCP TypeScript SDK: register without `outputSchema`

This is one of the fixes for the Claude Code error `Permission prompt tool returned an invalid result`.